# Review comments: adding server-managed settings on top of an MDM policy for Claude Code

**The plan under review.** A Claude for Enterprise organization already deploys an MDM policy for Claude Code. The policy sets `apiKeyHelper`, sets `otelHeadersHelper` with `OTEL_EXPORTER_OTLP_*` variables, and turns on a cloud provider. The team will now publish permission rules through server-managed settings, with no helper, API address or telemetry variables, and expects every MDM key to keep working.

**Comment 1: the merge assumption is wrong.** By default, Claude Code selects one managed source and reads most keys from it, and server-managed settings outrank MDM. Per-key exceptions include cross-source lock keys such as the sandbox allowlist locks, the `env` block, `allowedProviders` (machine and server lists combine, v2.1.285 or later), login keys such as `forceLoginOrgUUID` and `forceLoginGatewayUrl`, and `customHeadersHelper`, `enforceAnthropicSignIn` and `allowedAdminConsoleOrgUUIDs`.

**Comment 2: prompts will be refused.** Once the server-managed settings are selected, the MDM `apiKeyHelper` stops being in effect. Claude Code v2.1.314 or later then refuses prompts in sessions that would use a saved claude.ai login when two things hold. The machine's policy turns on a cloud provider, or any source sets a non-Anthropic API address, and the server-managed settings neither set a helper nor name Anthropic's API address. This plan meets both. Choose one remedy: keep the helper and its API address in effect, name Anthropic's API address in the server-managed settings, or delete the helper from the MDM policy.

**Comment 3: the telemetry variables won't land.** A source that delivers `otelHeadersHelper` claims the telemetry unit, the group of exporter, content-capture and beta tracing variables that Claude Code takes from a single source. It supplies them only when selected. The unselected MDM policy will contribute none and will still stop lower sources from supplying them.